Whether Claude.ai members can share a project with new recipients (people, groups, or the whole organization) depends on the organization's project sharing setting. To find changes to it, call `GET /v1/compliance/activities` in the Claude Compliance API and read the `updates` array of each `ClaudeOrganizationSettingsUpdated` activity. The matching entry is the `ClaudeAIProjectSharingEnabled` object, with optional boolean-or-null `current_value` and `previous_value` fields and the type `claude_ai_project_sharing_enabled`.